# RICE and ICE Compared

Two of the prioritization frameworks in the `roadmap-update` skill of Anthropic's Product Management plugin produce a numeric score. They differ in their inputs and in how much data they demand.

```
RICE = (Reach x Impact x Confidence) / Effort
ICE Score = Impact x Confidence x Ease
```

| Input | RICE | ICE |
|---|---|---|
| Reach | Users or customers affected in a given time period, as a concrete number such as "500 users per quarter" | Not an input |
| Impact | Effect per person reached: 0.25 minimal, 0.5 low, 1 medium, 2 high, 3 massive | Effect on the target metric, 1-10 |
| Confidence | In the reach and impact estimates: 50% low (gut feel), 80% medium (some evidence), 100% high (backed by data) | In the impact estimate, 1-10 |
| Cost of the work | Effort, in person-months across engineering, design and any other functions | Ease, 1-10 |

The last row holds the main structural difference. RICE divides by Effort, so more person-months lower the score. ICE multiplies by Ease, the inverse of effort, so an item that is easier to implement gets a higher number and a higher score.

ICE is presented as the simpler method, with three dimensions on one shared scale against RICE's four. The skill recommends it for quickly prioritizing a feature backlog, and calls it good for early-stage products or for situations in which the data RICE needs is lacking.